Back from a week of vacation, the developer of a sheet-music store remembers a bulk job that asked Claude to describe the difficulty of each piece. The answers are still there to download, which raises a question: does this feature keep data on the platform's side?

It does. The Message Batches API, which processes Claude Messages requests in the background, requires asynchronous storage. It has 29-day retention, and results can be downloaded for 29 days after the batch is created. The feature is marked not eligible for zero data retention (ZDR).

The store's developer can count on collecting results days later within that window, and should record batch processing in the project notes as a feature with 29-day retention and no ZDR eligibility.